**Acknowledging, stopping or sending a heartbeat for a work item**

A `BetaSelfHostedWorkHeartbeatResponse` in the Anthropic Python SDK comes from POST `/v1/environments/{environment_id}/work/{work_id}/heartbeat`, which is the beta method `client.beta.environments.work.heartbeat(work_id, *, environment_id, **params)`. Acknowledging a work item in an environment's queue returns the `BetaSelfHostedWork` itself; that request goes to the item's `/ack` route through `ack(work_id, *, environment_id)`. Stopping an item yields a `BetaSelfHostedWork` as well, by a POST to the item's `/stop` route through `stop(work_id, *, environment_id, **params)`.

```python
# client: Anthropic Python SDK client; params: request parameters
beat = client.beta.environments.work.heartbeat(work_id, environment_id=env_id, **params)
acked = client.beta.environments.work.ack(work_id, environment_id=env_id)
stopped = client.beta.environments.work.stop(work_id, environment_id=env_id, **params)
```